Leadership needs a plain-English account of every line that shifted by more than 10% or $50K, measured against both the previous month and the budget, saved where the close files live. One request in Claude Cowork, which needs no Finance plugin, produces that draft. This is the variance commentary prompt:

```
Draft this month's variance commentary for the monthly review. Compare actuals to last month and to budget, and for every line that moved more than 10% or $50K explain what moved and why, in plain English for a leadership audience. Write it to the close folder.
```